# Two Telemetry Streams in Claude Desktop on 3P

Claude Desktop on third-party (3P) is the Claude Desktop app configured with an inference provider such as Google Cloud's Agent Platform, Amazon Bedrock, or Microsoft Foundry. It can produce two streams of telemetry, and they have different recipients.

One stream goes to Anthropic. By default the app sends a small amount of operational telemetry, made up of crash reports and product analytics. The other stream is an export of session activity to an OpenTelemetry collector that the organization runs. That export stays off until the organization sets it up, and it operates independently of whatever is sent to Anthropic.

## What appears only in the organization's stream

Content capture adds content to the export. Captured content travels to a single destination, the address configured as `otlpEndpoint`, and Anthropic does not receive it.

User attribution follows the same boundary. Two attributes, `enduser.id` and `process.owner`, are attached to the OpenTelemetry export and to nothing else, so the telemetry bound for Anthropic carries neither one.

Traces are also part of the export and are in beta. They supply spans for model requests and for tool executions.

## Export and inference are separate paths

The rule about content capture describes the export. The conversation itself still goes to the inference endpoint, where handling depends on the provider. For Google Cloud's Agent Platform and Amazon Bedrock, the cloud provider governs data handling. For Microsoft Foundry, Anthropic operates the Claude models and handles conversation data as an independent processor for Microsoft. On the Claude API, Claude Platform on AWS, and Claude Models on Google Cloud (Anthropic managed), conversations are sent to Anthropic.